**The tool runner's thread option**

The `thread=False` argument to `tool_runner` in the Python SDK stops the beta tool runner from using a message thread, which it otherwise does by default. Message threads are a Claude API beta (`message-threads-2026-08-12`) that keeps a conversation on the server so that later requests carry only new messages. Set the option when you create the runner:

```
Python      tool_runner(..., thread=False)
TypeScript  toolRunner({ ..., thread: false })
C#          ToolRunner(parameters, tools, thread: false)
Go          BetaToolRunnerParams{DisableThread: true}
Java        ToolRunnerCreateParams.builder().thread(false)
PHP         toolRunner(..., thread: false)
Ruby        tool_runner(..., thread: false)
```